A developer building a spreadsheet-cleanup agent is uneasy about shell commands: are they executing directly on her workstation, or somewhere separate? She uses self-hosted Claude Managed Agents on the Docker Compose stack, where each session runs in a sandbox container of its own, and she wants evidence.

A one-line test provides it. With an agent that has the built-in tools (`agent_toolset_20260401`), she opens the `ant` CLI chat view using `ant beta:sessions connect "$SESSION_ID"` and sends:

```text
Run `hostname` with the bash tool and tell me the output.
```

The reply is a hostname beginning with `cma-sandbox-`. That is the name of the sandbox container that executed the command, which confirms the tool ran in a sandbox and not on her machine. Running `docker ps --filter label=cma-server.sandbox` in another terminal shows the same container.